**Is `session.status_idle` my "finished" signal?**

*My client treats any idle event as the end of the job. Can I keep that logic now that my Managed Agents agent starts workflow runs?*

No. In Claude Managed Agents (beta), a workflow run is a background execution of a program that the agent wrote to coordinate many agents, and an idle session doesn't prove that such work has finished. Check two conditions, in this order:

1. Each run that you saw created has sent its `workflow_run.status_ended` event.
2. Afterward, a `session.status_idle` event arrives whose `stop_reason` is `end_turn`, and it wasn't caused by a request of your own, such as an interrupt.

Only when both are true is the work done. An `end_turn` idle that arrives while a run is still open doesn't count.